Logs from a warehouse shift-scheduling tool show Claude's reasoning in staging and blank entries in production. The code is the same in both, but the two environments call different Claude models.

Configuring thinking, Claude's reasoning before an answer, involves display defaults that vary by model. Many models default to `"omitted"`, which returns thinking blocks with a signature and no text. Setting `display` to `"summarized"` in `thinking` removes the reliance on a default. Claude Opus 5.6 and Claude Sonnet 5.6 can still return an empty block with that value, even in a response that ends normally.

Two further values need betas, and without its beta each gives a 400: `"updates"` requires `thinking-display-updates-2026-08-18`, and `"titles"` requires `thinking-display-titles-2026-12-01`. Only streaming requests get titles, and not for every block. Requests that use thinking are also subject to a set of limits, which Anthropic's thinking configuration reference lists beside the display defaults.